**My code posts "continue" after every grading round. Is that needed?**

I carried the habit over from chat loops: each time my Claude Managed Agents session gets grader feedback, I send a `user.message` so the agent won't stall.

**Answer:** You can delete that step. Once a session in Managed Agents (beta) has an outcome, defined with `user.define_outcome` and checked by a grader against your rubric, the agent drives the loop by itself. It keeps iterating until it succeeds or runs out of iterations, with no `user.message` required.

The event is still accepted during the run, and its purpose there is direction. If you watch the work and want the agent to handle something differently, send a `user.message` saying so while the outcome is in progress.